**Embedding comparison in semantic search**

Embedding comparison is the core of the semantic search process in a RAG (retrieval-augmented generation) pipeline. A text embedding is a list of numbers representing the meaning of some text, and comparing embeddings determines which text chunks are most similar to a user's question. In a RAG application built with the Claude API, generating the embeddings is quick and straightforward; the real challenge is using them effectively to find the most relevant content.